When a customer keeps paying late, a business owner needs a reminder that fits that history. Anthropic's Small Business plugin shows one such email for a fictional client that was late on 3 of its last 4 invoices and is now 47 days overdue on USD 450. That client is scored `repeat-late`, and the tone chosen is Firm. The email appears in `firm-reminder.md`, a reference example for the plugin's invoice-chase skill in the GitHub repository anthropics/knowledge-work-plugins.